**The `anthropic-workspace-id` header on Claude Platform on AWS**

`anthropic-workspace-id` is the request header that names the workspace when the beta List Memory Versions endpoint, which returns a memory store's version history, is called on Claude Platform on AWS. In the curl example its value comes from the shell variable `ANTHROPIC_AWS_WORKSPACE_ID`, and it travels together with the SigV4 signing options and the `anthropic-version` and `anthropic-beta` headers.

```bash
-H "anthropic-workspace-id: $ANTHROPIC_AWS_WORKSPACE_ID"
```